Rafael is porting a film-production company's admin console from raw HTTP calls to typed TypeScript. One screen is left: it creates, shows, edits and lists the records that the company's Anthropic organization keeps under `/v1/organizations/external_storage`.

The Anthropic TypeScript SDK names this beta resource external storage and places it at `client.beta.organization.externalStorage`. `create` sends POST /v1/organizations/external_storage. `retrieve` sends GET and `update` sends POST to /v1/organizations/external_storage/{external_storage_id}, both with the external storage ID as first argument. These three return a `BetaExternalStorage`. For the overview table, `list` sends GET /v1/organizations/external_storage and returns a `BetaExternalStoragesPageCursor`, with "Storages" in the plural.

```ts
const storage = client.beta.organization.externalStorage;
await storage.create({ ...params });
await storage.retrieve(externalStorageID, { ...params });
await storage.update(externalStorageID, { ...params });
await storage.list({ ...params });
```

`client` is the SDK client, and `params` represents the parameters of each request.